**Timeline: Run 1 of the Claude Code Migration Kit, step by step**

On 2026-06-10, in a sandbox, the Claude Code Migration Kit was tested by porting the Python library toml 0.10.2 to TypeScript. The library, MIT-licensed and published on PyPI, has 5 files, 1,425 lines and no dependencies. The kit's run notes record these events.

**Step 1, depmap trial.** The dependency-map script was given the package directory as `--root` rather than the repo root. It silently reported 0 edges, a wrong map that looked clean. The script now warns on 0 edges with multiple files.

**Step 1, skeptic round.** Reviewer agents confirmed 20/20 inventory rows but found 7 defects in the quality of the evidence. A dynamically created sentinel class, which TypeScript cannot express, surfaced as UNKNOWN and produced rulebook amendment A1, a Symbol brand.

**Step 2, bakeoff.** Comparing a rule-following translation with a native one exposed 14 material differences. The rulebook was right in 9, the native version in 2, both were defensible in 2 and both were wrong in 1. Nine rulebook silences were flagged, and 10 amendments were applied at the gate.

**Steps 3–4.** All 5 files were translated against the amended rulebook, with tsc running in the loop. It caught exactly 2 cross-file errors, a duplicated type alias and a callback signature narrower than the Python code's duck typing. One referee round fixed both.

**Step 6.** Because the Python tests import internals and die with the language, the run used a parity referee, which compares the port with the live original, as the feasibility calls had predicted. The referee had 2 bugs of its own before the port showed any: whitespace differences in the comparator, and JSON.stringify silently turning NaN and -Infinity into null.